Before a rollout of Claude Desktop on third-party (3P), an administrator named Yusuf has been opening each machine's settings by hand to see whether it can host a virtual machine. His fleet mixes macOS, Windows and Linux.

The readiness check, a standalone program that needs no installation or sign-in, does most of this work. Claude Desktop's virtual machine for tasks requires working hardware virtualization and, on Windows, the Virtual Machine Platform optional feature. The check verifies both, along with the macOS and Windows system requirements.

On Linux (beta), the virtual machine also needs certain packages and device access. The check verifies those and the CPU architecture, and Yusuf runs it without `sudo` from the folder that holds it:

```
chmod +x cowork-readiness-check && ./cowork-readiness-check
```

It doesn't check the distribution or its version, so he confirms Ubuntu 22.04 or later, or Debian 12 or later, himself.